**Refresh rate of custom Claude for Android widgets**

A custom Claude for Android widget usually loads new data every 15 to 60 minutes, even while the screen is off. It loads less often when the phone isn't being used. With Battery Saver on, it updates only when the user taps a button on it or opens Claude. Custom home screen widgets are in beta on the Pro, Max, and Ultra plans.